The continuation retry opens fallback credit recovery (Claude API beta, `fallback-credit-2026-07-01`): the refused partial response is appended to the conversation as a final `assistant` message and sent to another model with the refusal's token. Blocks of type `tool_use` are filtered out, and a closing text block loses its trailing whitespace. In Python:

```python
def continuation(content: list[BetaContentBlock]) -> BetaMessageParam:
    blocks = [block for block in content if block.type != "tool_use"]
    if blocks and blocks[-1].type == "text":
        blocks[-1] = blocks[-1].model_copy(update={"text": blocks[-1].text.rstrip()})
    return {"role": "assistant", "content": blocks}
```